**Worked Example: Tracing a Claude Opus 5.6 Call Through `AnthropicVertex`**

Follow one Python request to Claude Models on Google Cloud (Google managed) from the script to the endpoint. The client comes from the `vertex` extra of the Anthropic package, installed with `pip install -U "anthropic[vertex]"`.

```python
from anthropic import AnthropicVertex

project_id = "MY_PROJECT_ID"
region = "global"

client = AnthropicVertex(project_id=project_id, region=region)

message = client.messages.create(
    model="claude-opus-5-6",
    max_tokens=1024,
    messages=[
        {
            "role": "user",
            "content": "Name three uses for a paper clip.",
        }
    ],
)
print(message)
```

**Building the client.** The constructor receives a project ID and a region. Here `"global"` selects the global endpoint, and the client authenticates with Google Cloud Application Default Credentials.

**The `model` argument.** You write `model="claude-opus-5-6"` inside `messages.create`, yet this platform expects the model to be named in the endpoint URL. The SDK relocates the value there for you.

**The version.** Nothing in the script mentions `anthropic_version`. The SDK fills it in, choosing the same API version that it uses when talking to the Claude API.

**The destination.** A request like this one goes to an Agent Platform endpoint URL ending in `:rawPredict`. Streaming requests have their own suffix, `:streamRawPredict`.

**The project check.** The choice of model adds a condition that the code doesn't show. Claude Opus 5.6 requires one of two things from the project: data sharing is turned on, or zero data retention has been approved for that model. A project with neither gets a 403 error back, even when every line above is correct.